**Comparing four dense vendor proposals with Claude. Question above them or below? I can't imagine it matters.**

It matters, and the answer is below. Paste the four proposals first and finish the prompt with your comparison question. In tests, a query placed at the end improved response quality by up to 30 percent, and the effect was strongest on complex, multidocument inputs, which describes your case well. Read "up to" literally: 30 percent is the top of what was measured, not a fixed gain for every prompt.

The ordering is part of the long context advice for current Claude models (Claude 4.6 and later, plus Claude Haiku 4.5), meant for inputs of 20k+ tokens.